Most of a sixth-grade class scored full marks on Friday, yet on Monday their teacher found that several students had used a method that only happened to work.

The `k12-check-for-understanding` skill from Anthropic's k12-teacher-skills repository requires Claude to design for this case. At least one item must let a student reach the correct answer by a faulty method, or expose partial understanding in a "correct" response. The skill calls this discrimination.

Every item must also reveal thinking, not just correctness. In multiple-choice items, each distractor (wrong option) maps to a named error from the error map Claude builds beforehand. In constructed-response items, the prompt explicitly asks for the explanation, justification or work. The wording fits the grade: "How do you know?" at grade 3 and "Explain how you decided" at grade 6.